Zero missed edges and zero invented edges, from both reviewers, is the bar for a clean review round of a dependency map. When a round turns up a confirmed error, the repair goes into the script that generates the map, and it must cover the general pattern instead of the specific files found. A full regeneration follows, then new reviewers check new files. This loop is defined in `prompts/01-dependency-map.md` of the Claude Code Migration Kit.